Saved rows for November and December 2026 should be replaced with freshly requested data if you store Claude Enterprise spending figures. The new totals may come out higher than your stored ones, but the difference isn't an additional charge. It comes from a December 22, 2026 change to Claude Enterprise cost and usage reports, which started showing some costs during the month instead of after the month closes.